**Why "close the invoice" does not authorize changing a fiat value in TRES**

A user who asks Claude to close an ERP invoice against a blockchain transaction has not, by that request, agreed to rewrite the transaction's fiat value. Aligning that value is a distinct write, so it requires a distinct and clear yes. Declining does not cancel the match: the records are still linked, though the bill or invoice may remain partially paid. This rule governs the `setManualFiatValue` mutation, and it comes from `tres-invoice-bill-matching`, a skill in the TRES Finance plugin for Claude Code.